An IT lead named Gareth supports a team with MacBooks, ARM64 Windows laptops, and Ubuntu workstations. Some engineers can send a terminal conversation to the Claude Desktop app, while others report that the command is unavailable. He needs to know which machines qualify.

The command is `/desktop` in Claude Code, which moves a CLI session into Claude Desktop. It works on macOS, Windows, and Linux outside WSL. Two platforms have extra requirements. ARM64 Windows needs Claude Code v2.1.334 or later. Linux needs Claude Code v2.1.335 or later and a graphical desktop, and on Linux the command isn't available in Docker, over SSH, or in a background session.

Gareth should therefore check the Claude Code version on the ARM64 and Ubuntu machines, then ask the Linux users whether they work inside a container or a remote shell. Sign-in type and model provider impose separate limits.